The accelerated close in the close-management skill of Anthropic's finance plugin is a 3-day calendar for organizations targeting a faster month-end close. T+1, the first business day after month-end, covers posting all journal entries (automated and manual), all subledger reconciliations, bank reconciliation, intercompany reconciliation and the preliminary trial balance. T+2 covers all balance sheet reconciliations, the tax provision, consolidation, draft financial statements, flux (variance) analysis and management review. T+3 covers final adjustments, the hard close, the reporting package and the forecast update.